"Meeting transcripts, notes & action items in Claude" is the tagline of a Claude marketplace listing for a tool that records meetings and takes AI notes on three platforms: Zoom, Microsoft Teams and Google Meet. That tool is tl;dv. Someone looking for it in the marketplace will find it titled "tl;dv - AI Note Taker & Meeting Recorder: Transcripts, Summaries & Meeting Minutes".